For weeks, a data journalist on Ubuntu left the Claude desktop app open, waiting for it to announce a new version and restart. It never did, and she began to wonder whether something was broken.

Nothing was. On Linux, where support is in beta, the Claude desktop app has no self-update. New versions arrive the way other packages do, through the system's regular package updates from Anthropic's apt repository:

```bash
sudo apt update && sudo apt upgrade
```

If she'd sooner avoid the terminal, her distribution's graphical software updater picks up new Claude Desktop versions as well. Either way depends on Anthropic's apt repository being registered on the machine. Without it, apt doesn't deliver new versions of the app.